Wedding seating charts are the product, and each couple's guest list is a different spreadsheet. The developer currently copies a list into the container by hand before every test and wants a repeatable sequence.

Her agent runs on Claude Managed Agents (beta) with one self-hosted sandbox per session, launched on her own servers. Anthropic doesn't mount files into self-hosted sandboxes, so session-specific files are staged in three ordered steps:

1. Put a file reference, here the guest list's S3 path, in the session's `metadata` field.
2. In the spawn script or `--on-work` handler, which is the code that launches the sandbox for claimed work, retrieve the session through `GET /v1/sessions/{session_id}` and read `metadata`. The claimed work item has the session ID but no metadata.
3. Stage the guest list into the working directory before any tool runs.

Each step depends on the output of the one before it.